Every Sunday night, a fantasy football app asks `claude-opus-5-6` to write matchup recaps, using a long style guide as its instructions and the week's scores as the user message. The developer wants to measure the request before it goes out, but isn't sure what to hand over so that the measurement describes the real call.

With the Claude API TypeScript SDK, the method is `client.messages.countTokens`, and its arguments mirror the request being planned: the `model` ID, the `messages` array and the `system` prompt. Like `client.messages.create`, it is awaited. Reusing the same variables in both calls keeps them aligned, style guide included.

```typescript
const system = styleGuide;

const countResponse = await client.messages.countTokens({
  model: "claude-opus-5-6",
  messages: messages,
  system: system,
});

const response = await client.messages.create({
  model: "claude-opus-5-6",
  max_tokens: 16000,
  system: system,
  messages: messages,
});
```

The size of the planned input is then `countResponse.input_tokens`.